Sometimes a plugin marketplace validation in the Plugins API for Claude Enterprise organizations cannot validate anything. That happens when the archive or repository is unreadable, or when `marketplace.json` is absent, malformed or over a limit. The report then describes the failure in one field and supplies a stable identifier for it in another, and both are null when validation did proceed. The description is `manifest_error`; the stable identifier is `manifest_error_code`.